To save retyping, a developer at a museum audio-guide startup is about to paste a token into his shell profile so that every terminal has it. He needs the token for one cURL request that creates an agent session, and the same machine runs services that authenticate by exchanging their workload identity.

That shortcut would backfire. His services use Workload Identity Federation, which exchanges a workload's identity token for a Claude API access token. `ANTHROPIC_AUTH_TOKEN` takes precedence over federation settings, so wherever the variable is set, it wins over the federation configuration.

For a cURL request to Claude Managed Agents (beta), the variable should be set only in the shell where that request runs:

```bash
export ANTHROPIC_AUTH_TOKEN="<access token>"
```

He types this in one terminal, runs cURL there, and leaves his profile alone. The services keep using their federation settings.